# How to prepare a safe environment for the computer use tool

The computer use tool hands Claude a mouse, a keyboard, and screenshots of a desktop. Its risks differ from those of standard API features, and they grow when the desktop is connected to the internet. Your application executes every call in an environment you control, so setting up that environment is your job.

**1. Give Claude its own machine.** Use a dedicated virtual machine or container with minimal privileges. This guards against direct attacks on the system and against plain accidents.

**2. Keep secrets out of reach.** Avoid exposing sensitive data such as account login information to the model, which helps prevent information theft.

**3. Narrow the network.** Restrict internet access to an allowlist of domains so that Claude meets less malicious content.

**4. Add a human checkpoint.** Have a person confirm any decision that could have meaningful real-world consequences. The same applies to tasks that need affirmative consent: accepting cookies, completing a financial transaction, or agreeing to terms of service.

**5. Tell your users.** Before you turn on computer use in a product of your own, explain the relevant risks to end users and obtain their consent.

One reason for isolating data and actions is prompt injection, in which content carries commands aimed at the model. With the computer use tool, Claude in some circumstances follows commands that it finds on a webpage or inside an image, even when they contradict your instructions. Such content can override what you asked for or lead Claude into mistakes. Keeping Claude apart from sensitive data and sensitive actions limits what an injected command can reach.